**Q: Legal-builder-hub warned me that it "may be project-scoped." I'm guessing that's because I launched it from a project folder?**

Yes. The cold-start interview of legal-builder-hub, a plugin in Anthropic's anthropics/claude-for-legal repository, includes an install scope check before the orientation. If the working directory is inside a project rather than your home directory, Claude warns once that the plugin may be project-scoped, which would mean it can read only files in that directory. Claude then asks you to confirm one of two choices before proceeding. You can continue with project scope, in which case you will need to move files into that folder, or you can pause and reinstall user-scoped as described in QUICKSTART.md. When the working directory is your home directory, the check is skipped silently.